**Design note: a client for the Claude Tag List Bundle Targets endpoint**

*Purpose.* The client shows which Slack channels and Slack workspaces a Claude Tag Bundle is attached to. The Claude API provides this through `GET /v1/organizations/claude_tag/bundles/{bundle_id}/targets`, a beta endpoint whose results are called Bundle Targets.

*Headers.* Both `anthropic-version` (a string) and `anthropic-beta` (an array of AnthropicBeta values) are optional on this endpoint. The client sends them anyway, matching Anthropic's example request: `anthropic-version: 2026-10-21` and `anthropic-beta: experimental-claude-tag-2026-10-21`.

*Parsing a target.* Anthropic's example response shows a Slack channel target in this shape:

```json
{
  "id": "id",
  "created_at": "2019-12-27T18:11:19.117Z",
  "slack_channel_id": "slack_channel_id",
  "type": "slack_channel"
}
```

The client reads `type` first and uses `slack_channel_id` when the value is `"slack_channel"`. Because the list can also contain Slack workspaces, the parser should not assume that every entry is a channel. The `id` and the `created_at` timestamp are stored alongside.

*Error handling.* Four error codes are specific to this endpoint: `api_key_scope_missing`, `claude_tag_writes_not_enabled`, `compliance_configuration_restricted` and `organization_level_scoped_api_key_required`. Every one of them arrives with HTTP status 403, so the client cannot tell them apart by status. It branches on `error.details.error_code` in the response body, where the code is reported, and logs that value. A fallback branch covers the Claude API's general HTTP errors, which this endpoint can return as well.